"If the assistant decides to cancel an order, does it reach into our system and do it?" A developer adding Claude to a furniture store's support desk asks this before connecting a cancellation function.

With tool use on the Claude API, the model never runs anything on its own. A tool is an operation made available to Claude, and calling it takes three steps. Claude emits a structured request. Something other than the model runs the operation: the developer's code, or Anthropic's servers for server-executed tools such as `web_search`. The result then flows back into the conversation.

The store's cancellation function is a tool the developer defines, so the request arrives as a `tool_use` block in the API response. The order is canceled only when the store's code runs the function, and that code reports the outcome in a `tool_result` block.